**Keeping track of live deals with the Investment Banking plugin**

A banker running several live deals needs to check where each one stands, keep its milestones current and follow the open action items. Anthropic's Investment Banking plugin, published in the anthropics/financial-services repository on GitHub, handles this work through a skill named `deal-tracker`. That skill is what Claude is instructed to load when the user runs the matching command, which exists to track and review the live deal pipeline:

```
/deal-tracker
```